A hotel group's guest-messaging assistant runs in two regions, and each region has its own SPIRE trust domain. The developer registered the European domain with Anthropic and now hopes the Asian workloads can share that registration.

They need their own. In Workload Identity Federation for the Claude API, a federation issuer tells Anthropic where to find the keys that sign a workload's identity token, which SPIRE calls a JWT-SVID. Every SPIRE trust domain has separate signing keys and a separate OIDC Discovery Provider, so the count is one issuer for each trust domain. The second region gets a second issuer:

```json
{
  "name": "spire-asia",
  "issuer_url": "https://oidc-discovery.asia.example.com",
  "jwks": { "type": "discovery" }
}
```

Federation rules, which match SPIFFE IDs and map them to Anthropic service accounts, follow the same split. A rule that matches Asian SPIFFE IDs carries the Asian issuer's `fdis_...` value in `issuer_id`, because that issuer owns those IDs.